**The fingerprint pipeline for a supplied MCP tunnel certificate's CA**

```bash
openssl x509 -in ca.crt -noout -fingerprint -sha256 | cut -d= -f2 | tr -d : | tr A-F a-f
```

This pipeline prints the SHA-256 fingerprint of a certificate authority (CA) certificate. When you supplied the server certificate for a Claude Enterprise MCP tunnel and are replacing its CA, run it in the directory holding the `ca.crt` of the CA that signed the deployed `tls.crt`. Save what it prints, because an Owner later uses that value to revoke the old CA.